**I was told any Claude API prompt past 100,000 tokens moves to a pricier tier on every model. True?**

That holds for one model only. Claude Haiku 5.5 is the exception: there, prompts over 100,000 tokens cost more. Everywhere else on the Claude API, long-context requests are billed at standard pricing, with no special rate for length.

As an example, a 120,000-token prompt sent to Claude Haiku 5.5 falls under the higher cost because it is over the threshold, and an 80,000-token prompt to the same model does not. Send the 120,000-token prompt to a different Claude model and standard pricing applies.